**Q: Can I connect a customer's EFS bucket today and attach their user profile next week, once I've tracked down the ID?**

No. With Enterprise Frontier Safeguards (EFS, in beta on Claude Platform), the customer's user profile has to be set at the time you connect their bucket, and there is no way to add it afterward. Skipping it has a real consequence: other customers' data can end up in that bucket.

Get the ID first. In the Claude Console, select **Use this storage destination exclusively for one of your customers** and pick the user profile. With the Admin API, include `user_profile_id` in the `POST /v1/organizations/external_storage` request that registers the bucket.